**Questions and answers: where Claude's preserved thinking applies**

*What does the feature do?* On Claude models that run the prefix check, a test that nothing before a thinking block has changed, preserved thinking determines whether the model can use a block you return from an earlier turn. That reuse lets Claude continue from its previous reasoning.

*Do returned blocks cost anything?* Yes. On models with preserved thinking, the blocks that are usable stay in context and are billed as input.

*Is it in beta?* No, its status is stable.

*Which model IDs have it?* In the Fable and Mythos families, `claude-fable-5-1`, `claude-fable-5-2`, `claude-mythos-5-1` and `claude-mythos-5-2`. For Opus, `claude-opus-5-5` and `claude-opus-5-6`. For Sonnet, `claude-sonnet-5-5` and `claude-sonnet-5-6`. For Haiku, `claude-haiku-5-5`.

*Is it limited to the Claude API?* It isn't. It is also stable on Microsoft Foundry, Claude Platform on AWS, Amazon Bedrock including bedrock-runtime, and Claude Models on Google Cloud, whether Anthropic managed or Google managed.

*What is a thinking block bound to on these models?* Three things: the content before it (`system`, `tools` and all earlier messages), the model, since each reads only some other models' blocks, and, for blocks from certain models, the account.

*How do I carry a conversation to a different cloud or account?* Treat the move as you would a model switch and keep sending the complete history, with assistant turns exactly as the API returned them. Be aware that Claude Code and the Claude Agent SDK can return a 403 error for a conversation that comes from another organization.